**How to Match a Deal or Dispute Practice to a Claude Plugin**

A plugin packages skills, subagents and connectors for one legal practice area. These steps use the descriptions in Anthropic's *Claude for the legal industry* guide.

1. **Survey the options.** Twelve plugins are designed for legal professionals: Commercial Legal, Corporate Legal, Employment Legal, Privacy Legal, Product Legal, Regulatory Legal, AI Governance Legal, IP Legal, Litigation Legal, Law Student, Legal Clinic and Legal Builder Hub.

2. **For deal work, look at Corporate Legal.** The guide sums it up as "M&A diligence at scale." Given a data room, the plugin extracts issues, and it can run tabular review across hundreds of agreements. It also builds disclosure schedules, drafts board consents and tracks the closing checklist.

3. **Consider which parts of Corporate Legal apply.** Setup is modular across four areas: deals, board work, public company governance and entity compliance.

4. **For disputes, look at Litigation Legal.** On the management side it covers matter intake, portfolio tracking, legal holds and subpoena triage. For case preparation and drafting it covers demand letters, chronologies, depo (deposition) prep, privilege logs, claim charts and briefs.

5. **Note the practice setting.** Litigation Legal adapts to three kinds of practice: in-house, firm associate or solo.